Sent is a connector listed in the Claude marketplace on claude.com. Adding it connects Claude to Sent so that Claude can send and manage customer messages on three channels: SMS, WhatsApp and RCS. The listing also presents it as a way to build and manage production messaging agents and workflows, and it names notifications, reminders, alerts and one-time passcodes (OTP) among the uses for those text messages.